A 404 Not Found response from `GET /v1/compliance/apps/sessions/remote/{session_id}/messages`, the Compliance API's transcript endpoint for cloud sessions in Claude Enterprise organizations, is not proof of a mistyped session ID. A nonexistent session is one cause among four. The same status is returned when the session is `pending`, when it has been deleted, or when it belongs to an organization that the key cannot read.